**Q: I'd have guessed that running an AI agent on an hourly timer is just the weaker version of continuous monitoring. Did Carvana give any reason for doing it with Claude Tag?**

Carvana gave two reasons. Alex Devkar, SVP of Engineering and Analytics at Carvana, said in Anthropic's case study that the hourly approach costs less than continuous monitoring, and that it helps engineers stay focused on higher-priority work. He was describing the Carvana teams that schedule Claude Tag, Anthropic's Slack-based AI agent, to check pipelines and feature flags once an hour, identify problems, and start the follow-up. The reasoning behind it is that not every issue needs to interrupt an engineer in real time. The cost comparison is Devkar's own statement, and the case study attaches no figure to it.